**From vulnerability finding to resolution in one session**

An engineer working in Claude.ai or Claude Code can open a reported vulnerability, put questions about it to Claude, begin fixing it, and mark it resolved without leaving the session. What makes this possible is the MCP (Model Context Protocol) connector for Claude Security, part of the version Anthropic released on October 21, 2026.